A static list is one way to put key figures like TAM, CAGR or projections on a slide; an alternative worth considering is to show how the values relate. Arrows, chevrons and connectors can depict progression, primary metrics can be set larger than their labels, and elements can be placed so their positions convey a logical flow. The Pitch Agent plugin's pitch-deck skill, in Anthropic's anthropics/financial-services repository, offers this as a suggestion in its formatting standards, calling the three methods visual flow indicators, size hierarchy and spatial arrangement.